An angry message about a failed software installation still contains a technical problem that needs routing. Claude might attend to the anger first and misclassify the ticket, because dissatisfaction can take priority over the underlying problem. The fix for a classification prompt, including one sent to `claude-haiku-5-5` as in Anthropic's example, is to direct Claude on when sentiment should count. One option is to instruct it to ignore all customer emotions and analyze only the request's intent and the information being sought. This edge case is Claude prioritizing emotion over intent.